Stewart White, VP of Growth at the AI sales company Attention, said the company realized early on that transcription alone was not enough. His explanation in Anthropic's case study was: "Sales teams did not need more text; they needed action." White also named a requirement about scale. Attention, which went on to choose Claude as its reasoning engine, needed a model with a massive context window whose performance did not degrade as data volume increased.